**Q:** Which individual files does srt write-protect no matter what I configure?

**A:** Anthropic Sandbox Runtime (srt) lists nine always-blocked files among its mandatory deny paths, which are blocked from writes even inside an allowed write path. They fall into three groups:

- Shell config files: `.bashrc`, `.bash_profile`, `.zshrc`, `.zprofile` and `.profile`
- Git config files: `.gitconfig` and `.gitmodules`
- Other sensitive files: `.ripgreprc` and `.mcp.json`

None of them has to be listed in `denyWrite`. A setting such as `allowWrite: ["."]` makes the current directory writable, but a sandboxed command still cannot write to these files there.